A few days was the period over which new Claude Platform credits were expected to arrive in subscriber accounts. That rollout window applied to the monthly API credits for Claude's Max, Ultra, and Team plans, and it came from Anthropic's announcement of those credits in the Claude changelog on October 7, 2026.